**Prompt cache reads: the Claude Sonnet 5.5 rate**

Prompt cache reads on Claude Sonnet 5.5 became cheaper on October 7, 2026.

| | Before | After |
|---|---|---|
| Price per million tokens | $0.20 USD | $0.10 USD |
| Multiple of base input price | 0.1x | 0.05x |

The change covered reads only, leaving cache writes and every other price as they were. Cache read pricing differs by model, so these figures describe Claude Sonnet 5.5 and should not be applied to other Claude models.